**What should my parser branch on for advisor results?**

*I handle Claude API response blocks by their `type`. For the advisor tool I only ever see one type, yet the fields inside keep changing. What's the right check?*

Go one level deeper. The advisor tool (beta) lets the request's model consult a second model, and its response block is always `advisor_tool_result`. The part that varies is the block's `content`, a discriminated union, meaning its own type tells you which fields exist:

- `advisor_result` has `text` and `stop_reason`.
- `advisor_redacted_result` has `encrypted_content` and `stop_reason`.
- `advisor_tool_result_error` has `error_code`.

Which of the first two you receive depends on the advisor model: Opus 4.8 returns plaintext, while Claude Opus 5.6 returns encrypted output. The third marks a failed consultation. Switch on the type of `advisor_tool_result.content`, since the block type can't distinguish these cases.